A CFO types into Claude Code that the company's gains and losses in TRES Finance should switch from first-in, first-out to last-in, first-out.

The tres-settings-management skill in the TRES Finance plugin has a set workflow for this request. Claude is told to query the current value first:

```graphql
admin { organizationSettings { costBasisStrategy } }
```

Next it shows the change, for example "Current: FIFO → New: LIFO", and gives this warning: "Changing the cost basis method will trigger recalculation. This affects all historical gain/loss calculations." It then asks for approval, and only afterward executes the mutation:

```graphql
setOrganizationSettings(costBasisStrategy: LIFO)
```

The warning is there because the skill treats `costBasisStrategy` as high-risk: changing it mid-period can cause recalculations across the entire organization.